A group leader asks a postdoc for a full written plan covering rationale, risks, execution and where the work leaves her professionally. She needs an outline. Phase 4 of Skill 8 (Integration and Synthesis), in the scientific-problem-selection skill of the Bio-Research plugin from anthropics/knowledge-work-plugins, defines an integration document in five sections. Problem Selection Rationale explains how the idea arose, why it matters and her competitive advantage. Risk Management holds the assumption analysis table, go/no-go experiments, a timeline with checkpoints and mitigation strategies. Execution Strategy covers fixed versus floating parameters, decision tree navigation, adversity response protocols and a project ensemble, meaning alternative paths. Communication Plan gathers the deck, summary, pitch and key messages for different audiences. Career Alignment addresses fit with her trajectory, skills to develop, network to build and next steps after the project.